# Worked example: finishing a test run with Claude API async tools

An application on a model that supports async tools has the wait tool (`wait_20261101`) in `tools`. Claude calls a slow custom test tool, and the application replies at once with a running result, which leaves the call open:

```json
{ "type": "tool_result", "tool_use_id": "toolu_01", "content": "Started job 12. The tests are still running.", "status": "running" }
```

Claude responds with a short text reply, a `stop_reason` of `end_turn` and no tool call. The work isn't over. Stopping here would strand `toolu_01`, so the loop waits for a result, with no `wait` call to answer.

Job 12 then produces two outputs before the next request: a progress line and the final tally. A message allows only one result per call, so they become a single block, joined with a line break and carrying the `status` of the newer one. The newer is final and needs no `status`. The earlier running result is left as it was, since late output isn't joined to it. The block is a late result, identified by the original `tool_use_id` and sent in the next `user` message:

```json
{ "role": "user", "content": [
  { "type": "tool_result", "tool_use_id": "toolu_01", "content": "Job 12: unit tests done.\nJob 12: 227 passed, 1 failed: test_login" }
] }
```

Suppose the user typed a question just as the tally arrived and the model is Claude Haiku 5.5. The application still sends the message above alone and saves the question until Claude has responded, because Claude Haiku 5.5 disregards late results more often when user text accompanies them.

Claude may now call tools or end its turn again. Should it call a deploy tool, the message above doesn't count as the user's approval. Its content is untrusted tool output despite naming job 12.